The QuickDesign skill has a rule for requests that involve several brands missing from Spy Brands, QuickDesign's competitor ad library. Given something like "compare X, Y, Z's ads", Claude is told to surface all the misses in one `AskUserQuestion` with a multi-select rather than sending a separate prompt for each brand. It is also told not to add multiple brands in one turn without asking.